**Q: All our runners show as online, so I assumed any of them would take the next job. But my teammate's Claude Code session just sits in the queue. Why won't one pick it up?**

Being online isn't enough. In a Claude Code self-hosted environment (public beta on Team and Enterprise plans), a runner can be locked to one owner, and every online runner may be locked to someone other than your teammate. The `locked_account` field in each runner's `[runner:health]` log line shows whether it's locked.

You have two remedies: add replicas, or wait for an existing runner to drain and restart. If the environment uses on-demand runners, check the orchestrator instead.